On Claude Fable 5.2, base input costs $8 per million tokens (MTok) and output costs $40 / MTok. Writing a prompt prefix to the 5-minute prompt cache costs $10 / MTok, writing to the 1-hour cache costs $16 / MTok, and cache hits and refreshes (reads from the cache) cost $0.20 / MTok. Claude Mythos 5.2 carries the same five USD rates, but it is a limited availability model, open only to organizations verified through Anthropic's verification programs.